The session tool runner of the Claude Managed Agents SDKs for Python, TypeScript and Go has one rule about what to give it and one about what to withhold. Give it all the custom tools that this client answers, that is, the tools your application executes. On a cloud environment, withhold the agent toolset (`agent_toolset_20260401`, the prebuilt tools such as `bash`). If the runner received it, the sandbox's commands would run on your machine too.